**Decision guide: choosing a slash command in Claude Code as of version 2.1.206**

Claude Code, Anthropic's terminal coding agent, offers slash commands for common jobs. Several of them changed between 2.1.202 and 2.1.206.

| Goal | Command | Relevant change |
|---|---|---|
| A quick look at a pull request | `/review <pr>` | Version 2.1.202 changed it back to a fast single-pass review. |
| A multi-agent review at a chosen effort level | `/code-review <level> <pr#>` | Version 2.1.206 improved findings quality on claude-opus-4-8 across all effort levels. |
| Finding and fixing setup problems | `/doctor` or its alias `/checkup` | Version 2.1.205 made it a full setup checkup that can diagnose and fix issues. |
| Typing a directory path | `/cd` | Version 2.1.206 added path suggestions, matching `/add-dir`. |
| Signing in through a gateway | `/login` | Version 2.1.206 added support for Anthropic-operated public gateway endpoints. |

**When a checked-in `CLAUDE.md` file could be shorter,** run `/doctor`. A check added in 2.1.206 proposes cutting content that Claude could derive from the codebase.

**When looking for the "claude command missing or broken" warnings,** open `/doctor` or `/status`. Since 2.1.203 they appear there instead of at startup.

**When the push target is not named `origin`,** `/commit-push-pr` can still auto-allow the push. From 2.1.206 it covers `git push` to the configured push remote, either `remote.pushDefault` or the only remote if the repository has just one, in addition to `origin`.

**When work moves to a git worktree elsewhere on disk,** expect a prompt. In 2.1.206 and later, `EnterWorktree` asks for confirmation before entering a worktree outside the project's `.claude/worktrees/` directory.